**Integral floats in the run1-toml difference report**

The run1-toml difference report in Anthropic's `code-migration-kit-with-claude-code` repository ruled "both defensible" on integral floats in the TypeScript migration of toml 0.10.2. Python emits `5.0`, but Translation A (rulebook-guided) and Translation B (scratch baseline) both emitted `5`. The report called the loss inherent to the JavaScript number model, and the only difference was that A flagged the divergence while B did not. It said the rulebook should declare the loss accepted so that the parity harness can normalize it (Amendment 4).